**Q: Go, self-hosted Managed Agents: `environments.NewWorkPoller()` claims, `HandleItem()` runs. Who posts the stop?**

`HandleItem()` does. It is the `EnvironmentWorker` method that handles one already-claimed work item, and it posts the stop signal for that item on its own. The poller, by default, also posts a stop for each item once your loop body finishes with it, because its `AutoStop` option defaults to true. With this combination, set `AutoStop` to `param.NewOpt(false)` and leave the stop to `HandleItem()`.

The rule is the same in the other SDKs that ship these helpers. In Python, set `auto_stop` to `False` when the loop calls `handle_item()`. In TypeScript, set `autoStop` to `false` when it calls `handleItem()`. Managed Agents is a beta feature.